**Q: A colleague mentioned something called the Development Partner Program from Anthropic. What is it, and do we have to take part?**

No, participation is optional. The Development Partner Program is an Anthropic program through which eligible organizations voluntarily share their Claude Code sessions with Anthropic. By joining, an organization allows Anthropic to use those sessions to improve its services, and that includes training its models. Anthropic describes the program as a transparent way for organizations to help shape Claude while keeping control over their data. Not every account qualifies: those on Anthropic's zero data retention agreement are not eligible. An organization that joins can leave whenever it wants, although data it already provided is stored for up to two years.